Owen built a chat button for his bookkeeping client that reads "Send email". The client never clicks it, because it does not say who gets the message or what it is about.

The Actions Specification (v2) of the Claude Agent SDK email-agent demo treats that wording as the bad example. Actions, the operations a user runs with one click, are meant to be highly specific to the user's actual workflow. The good example is "Send payment reminder to ACME Corp for Invoice #2024-001 (15 days overdue, $5,000)".

The same rule applies to templates, the patterns from which the agent creates actions. A template is tailored to the user's workflows, vendors, teams and processes, so it is `send_payment_reminder_acme` and not `send_email`. Owen should rewrite both his template and the label around the client's real customer and invoice.